**Where a scheduled run gets its network policy, variables and setup**

Which hosts a run may contact, which environment variables it sees and which setup scripts prepare it are all settings that a Claude Code cloud scheduled task takes from one place. That place is the cloud environment the task uses. Its network policy is inherited each time the task runs, so look at the environment when a run can't reach a host. These tasks, previously known as routines, are a research preview feature of Claude Code.